Lena, a game developer, has let Claude hand off several side jobs during a Claude Code session and has lost track of them. She also needs her terminal back to do other work, but she doesn't want the session to stop.

Two Claude Code commands solve these separately. `/tasks` lists the current session's background work, including subagents that have already finished. Subagents are what Claude delegates side tasks to. `/tasks` runs immediately even while Claude is responding, without interrupting the response.

To reclaim the terminal, Lena runs `/background`. It detaches the whole session, which keeps running as a background agent, and frees her terminal. The difference is one of purpose: `/tasks` reports on work within the session, while `/background` moves the entire session out of the terminal.